**Two stale secrets, two websites**

A biotech company's platform developer has moved two internal scripts onto new credentials. One script manages the organization behind the company's lab-notes app at `platform.claude.com`, and the other manages the employee organization at `claude.ai`. He opens one settings screen expecting to remove both old secrets there.

Both secrets are Admin API keys, which programs use to manage an organization, and where one is deleted depends on its kind:

| Kind of key | Where to delete it |
| --- | --- |
| Console Admin API key | The Admin keys page in the Claude Console (https://platform.claude.com/keys/admin-keys) |
| Enterprise Admin API key | The API settings page in claude.ai (https://claude.ai/admin-settings/api-access) |

He deletes the lab-notes script's old key in the Claude Console and the employee script's old key in claude.ai. Each deletion comes only after that script's calls have succeeded with its new key.